The standard Claude API response format is what Claude in Microsoft Foundry returns. That includes the `usage` object. The endpoint and authentication are Azure-native, using `https://{resource}.services.ai.azure.com/anthropic/v1/*` with an API key or a Microsoft Entra ID token, yet the response follows the usual format. Foundry-specific details appear in the HTTP headers, which include the `request-id` and `apim-request-id` identifiers.